**Q: I run identity for our company. If we adopt MCP Enterprise-Managed Authorization, where does the list of allowed servers live? I'd rather not learn yet another admin product.**

It lives in your enterprise identity provider (IdP). With the Enterprise-Managed Authorization extension for the Model Context Protocol (MCP), the IdP maintains a registry of approved MCP servers along with the access policies for each one. Administrators configure both in the identity management tools they already use.

Policy is therefore centralized: the record of which MCP servers are approved and the rules for who may use each of them sit together in the IdP. Employees don't make that decision by authorizing servers individually, as they would in a standard MCP deployment.